To show readers a progress timeline, the maker of a genealogy research app needs to know what happens, in order, when her fast model pauses to get help from a smarter one.

With Claude's advisor tool (beta, header `advisor-tool-2026-03-01`), the fast model is the executor and the smarter one is the advisor. A call on the Messages API goes through four steps:

1. The executor emits a `server_tool_use` block with `name: "advisor"`.
2. Anthropic runs the advisor model server-side, in a separate inference pass, with the executor's transcript as context.
3. The advice returns to the executor as an `advisor_tool_result` block.
4. The executor resumes generating, informed by what the advisor said.

Her timeline can mark the `server_tool_use` block as the request for help and the `advisor_tool_result` block as its arrival. Her code doesn't run the advisor itself, because Anthropic handles that step.